At a ski resort, the lift-operations assistant gets questions seconds apart during the morning rush and about half an hour apart after lunch. The developer finds that the long operations manual is reused in the morning but processed afresh all afternoon.

The cause is the time-to-live (TTL), meaning how long a Claude API prompt cache entry lasts. A content block marked `cache_control: { type: "ephemeral" }` with no `ttl` field gets the default of 5 minutes, and a half-hour gap outlasts that. Adding `ttl: "1h"` gives the entry a 1-hour TTL. These are the two markers as written on a system text block in the TypeScript SDK:

```typescript
const fiveMinuteSystem = [
  { type: "text", text: liftManual, cache_control: { type: "ephemeral" } },
];

const oneHourSystem = [
  { type: "text", text: liftManual, cache_control: { type: "ephemeral", ttl: "1h" } },
];
```

The second form covers the afternoon gaps, provided the prefix stays byte-identical from one request to the next.